**`claude plugin marketplace add` and reserved names**

`claude plugin marketplace add` is the Claude Code shell command that registers a marketplace, a catalog of plugins. It refuses a name reserved for official Anthropic marketplaces unless the source is an `anthropics` GitHub repository. The refusal starts with `Failed to add marketplace:` and continues with the sentence explaining that the name is reserved. When the source is neither GitHub nor Git, for example a local directory, the sentence closes with `can only be used with GitHub sources from the 'anthropics' organization`.